**Asking for a decision and citations in a vendor review prompt**

In a Claude Cowork vendor review, the phrases "clear go or no-go" and "required mitigations with owners" turn the memo into something procurement can act on, in place of a list of observations that someone still has to interpret. The instruction "cite the source document and section" makes the memo auditable. Every finding then traces back to a page in the SOC 2 report or a clause in the DPA (data processing agreement), so security and legal can verify it without re-reading the packet.